To find which file a Managed Agents session resource refers to and the path it is mounted at, read two fields on the entry. `file_id` gives the file's identifier, for example `file_011CNha8iCJcU1wXNR6q4V8w`, and `mount_path` gives the path, for example `/uploads/receipt.pdf`. In the example response of List Session Resources, a beta Claude API endpoint, these fields belong to the resource whose `type` is `file`.